A lab activity rate of 97%, and one candidate whose efficacy in mice was comparable to last-resort antibiotics, are the results Basecamp Research cites for antimicrobial peptides designed by its model. The mouse result concerns a single candidate, whereas the percentage describes activity in the lab. Both claims are Basecamp Research's own and appear on its Claude marketplace listing for the research-use-only connector to that model, EDEN by Basecamp Research.